An engineer whose service uses Claude Haiku 4.5 can read about that model in depth at https://www.anthropic.com/claude-haiku-4-5-system-card. If the service also uses Sonnet, the version matters: https://www.anthropic.com/claude-sonnet-4-5-system-card covers Claude Sonnet 4.5, and https://www.anthropic.com/claude-sonnet-4-6-system-card covers Claude Sonnet 4.6. Each of the three links documents one model. They open the Claude Haiku 4.5 System Card, the Claude Sonnet 4.5 System Card and the Claude Sonnet 4.6 System Card.